Her data migration is running slower than planned, and a platform product owner is tempted to mark it as fine so that leadership stays calm. She also has six risks on her list and is unsure how many to report. The stakeholder-update skill in Anthropic's Product Management plugin uses a Green/Yellow/Red status in executive updates, with Yellow meaning at risk. It advises that the color reflect the writer's genuine assessment and not what the writer thinks executives want to hear. In its words, "Yellow is not a failure — it is good risk management." On risks, the skill advises including only those the writer wants help with, and leaving out risks already being handled unless executives need to know about them. She would report Yellow and list just the risks that meet those conditions.